Whether the Learning Commons Knowledge Graph connector is available decides which instructions Claude follows in Step 2 of the k12-check-for-understanding skill (GitHub repository anthropics/k12-teacher-skills), a skill for building short formative math checks. If the connector is absent, the not-connected branch of the skill's SKILL.md governs. If it is present, Step 2 uses the Knowledge Graph call sequences laid out in the reference file `learning-commons-kg.md`.